**Q: Who is Anthropic's Code Modernization Playbook for? Will it help me get budget approved?**

It addresses technical leaders, and securing funding is one of its stated aims. Anthropic's Code Modernization Playbook says it delivers actionable strategies for identifying high-ROI (return on investment) modernization opportunities that align with strategic business objectives. It also says technical leaders will learn how to build compelling business cases that secure executive buy-in and funding. The method it names for those business cases is to quantify two things: the costs of inaction and the value of transformation. A leader following it would put numbers on both what happens if systems stay unchanged and what modernizing them is worth.